A factory's scheduling software lives on an internal Git server whose hostname resolves to a private network address. The operations engineer wants agents on self-hosted Claude Managed Agents to clone from it.

The setup depends on who controls the hostname's DNS records. If the engineer controls them, he lists the host in `git.allowed_hostnames` in the server's settings file and also adds it to `git.private_hostnames`, without a port:

```yaml
git:
  allowed_hostnames:
    - git.example.com
  private_hostnames:
    - git.example.com
```

If someone else controls the records, such as an outside vendor, he uses the host's IP address. The address goes in `git.allowed_hostnames` and in the repository URLs that he attaches to sessions. In either case, he applies the change after editing the settings.